Seven permissions go with the bot that serves the Claude Code Discord channel (research preview), which forwards Discord messages to your open session: Send Messages, Send Messages in Threads, Create Public Threads, View Channels, Read Message History, Add Reactions and Attach Files. The bot joins your server when you open a URL built with those permissions and the `bot` scope. You generate that URL in the Discord Developer Portal under **OAuth2 > URL Generator**.